Minutes before a call on a volatile market day, an advisor needs the value of one retirement account and expects the client to ask, "As of when?"

Among Schwab's balance tools, only `schwab-as-list-balances` returns an as-of time, the moment the figure refers to. That time is Eastern Time. For this reason the Schwab read rules in Anthropic's Claude for Financial Advisors plugin tell Claude to read balances with that tool even for one account.

Claude is to carry the as-of time with every balance and position figure. Where a figure has no as-of time, Claude says so, and it never gives today's date in its place. The advisor therefore has either Schwab's own time to quote or a plain statement that none came back.